The deprecated scope `org:billing_attribution` limits how an OAuth app can bill under Linked billing, the Claude Platform beta in which customers pay for a product's Claude usage through their own Claude organization. A customer whose approval covered that scope and nothing else receives no token of their own. The app therefore has a single way to bill them: its back end makes the requests as the app's operator service account.